Counting the full input of a Claude Messages API request takes an addition, since one field alone can understate it when the prompt cache is involved. Tokens read from the cache appear in `usage.cache_read_input_tokens`, and tokens spent creating the cache entry appear in `usage.cache_creation_input_tokens`. Adding both to `usage.input_tokens` gives the total number of input tokens in the request.